`previous_user_count` and `new_user_count` on a `claude_artifact_sharing_updated` activity give the number of accounts on an artifact's explicit read allowlist before and after a sharing change. `previous_write_user_count` and `new_write_user_count` give the same figures for the explicit write allowlist. In the Compliance API's GET `/v1/compliance/activities` results, each count is meaningful only when its matching mode is `users`: `previous_mode`, `new_mode`, `previous_write_mode` or `new_write_mode` respectively.